**`user.` and `system.` event types in Managed Agents sessions**

The `user.` prefix covers six event types in Managed Agents sessions on the Claude API (beta): `user.message`, `user.interrupt`, `user.tool_confirmation`, `user.custom_tool_result`, `user.tool_result` and `user.define_outcome`. A separate type, `system.message`, uses the `system.` prefix. Each of these strings can appear in an event's `type` field, and each is a valid value for the `types[]` filter of the List Events endpoint, `GET /v1/sessions/{session_id}/events`.